To learn whether a Zoom REST API failure is an auth, validation or server problem, a developer reads the HTTP status code. For the specific details, the developer reads the error message, and to pin down a specific issue, looks at the Zoom error code, the number Zoom returns in the `code` field of the error response. Those three readings are the first three steps of the troubleshooting checklist in the partner-built Zoom plugin's common-errors reference, in anthropics/knowledge-work-plugins.